**"Rules every client library shares" in anthropic-sdk-rust**

"Rules every client library shares" is a heading in CLAUDE.md, the guide for human and AI contributors in Anthropic's anthropic-sdk-rust repository. The rules beneath it concern how a client library is designed, and they do not depend on the programming language. The word "helper" has a fixed meaning there: hand-written public code built on the generated client. Topics under the heading include public API and compatibility, options, and requests and responses.